**The examples for adding a `wag` credential all have a `vlt_...` ID in them. Where does that come from? I'm using the Python SDK.**

It's the ID of a vault you create as step one of setting up workload authorization grants, the Claude Managed Agents beta (available by request) that lets an agent call an MCP server under its own identity. In Python:

```python
vault = client.beta.vaults.create(display_name="Service accounts")
print(vault.id)
```

The printed value looks like `vlt_011CZkZDLs7fYzm1hXNPeRjv`. Copy yours and substitute it for the sample ID in the next step, where you add the `wag` credential to the vault. With cURL it goes in the `/v1/vaults/<vault_id>/credentials` path, and with the `ant` CLI it is the value of `--vault-id`.